Part of an architecture firm's drawing-review agent operates desktop software through the `computer_20251124` tool on the Claude API, and another part names an advisor model from an earlier generation. The developer has cleaned up the captured requests, yet both parts still return 400 when replayed on Claude Fable 5.2.

No conversion of the capture can avoid these errors. On Claude Fable 5.2, a `computer_20251124` tool is a 400 outside Amazon Bedrock, and so is any advisor other than `claude-fable-5-2` or `claude-mythos-5-2`.

The aim was to measure preserved-thinking breaks: places where edited history invalidates a replayed `thinking` block. For this traffic, the developer measures them on the model that it currently runs, provided that model performs the check. Claude Opus 5.5, Claude Sonnet 5.5, Claude Haiku 5.5 and Claude Fable 5.1 are among the models that do.